A team building an insurance-quote tool uses Claude Platform on AWS. Their developer wants to pull the organization's event history, and he has spent an afternoon hunting for a way to create the key that a colleague at another company described.

He has no key to create. Claude Platform on AWS organizations don't create Compliance Access Keys or Admin API keys. To read the Compliance API Activity Feed (the organization's activity events) or to call the Safety Cases API, they use the platform's base URL and credentials.

The same holds for Claude Models on Google Cloud (Anthropic managed) organizations, with one added detail: they use the platform's credentials and its base URL without the workspace.

His colleague's pattern, sending a key in `x-api-key` to `https://api.anthropic.com`, belongs to organizations that hold one of those two key types.